More room, fewer messages, or no summary at all: these are the options when the Claude API returns no `compaction` block for a summarization request. The stop reason guides the choice. A cut-off summary shows `max_tokens`, and a summarization prompt that did not fit shows `model_context_window_exceeded`. The remaining possibilities are `refusal`, `tool_use`, and `end_turn`, the last meaning that no text came back. All five belong to on-demand compaction under the beta `compact-2026-09-04`.